# Reference table: keeping features off after Claude Desktop v20.24353.0

Claude Desktop v20.24353.0 (2027-01-05) added or widened several behaviors in third-party (3P) deployments. The table pairs each one with the control that disables it.

| What the release did | How to keep it off |
|---|---|
| Listed other apps' windows in the Claude tab's @ menu on Windows, so that Claude gets a picture of the window a user picks | Set `quickEntryScreenshotsEnabled` to `false` |
| Let Claude's steps in the built-in browser and in Chrome run under Bypass permissions (Skip all approvals in tasks) without Auto mode's check and mostly without asking, with deny and ask rules still in force | Set `disableBypassPermissionsMode` to `true` |
| Made Claude revisit a Claude tab conversation after answering, to save what users mentioned in passing, at a cost of more organization tokens | Add `mcp__memory` to `disabledBuiltinTools`, which turns off memory in that tab |
| Started local MCP servers of plugins that the organization requires or installs for all users in Code sessions, even with `isLocalDevMcpEnabled` at `false` | Also set `allowedPluginMcpServers` |
| Ran Claude in Chrome, with the Enterprise Admin Console, also where `isLocalDevMcpEnabled` is `false` | Turn off Claude in Chrome in the console |

Two rows share a theme: `isLocalDevMcpEnabled` set to `false` stopped being enough by itself in those cases. Before relying on `allowedPluginMcpServers`, note that it restricts remote servers in Code sessions too.

The setting `disabledBuiltinTools` also accepts narrower entries than a whole tool. An entry such as `WebFetch(domain:example.com)` targets one domain, and the same release made such entries hold for web fetch in chats, in tasks and in Code sessions alike.